Yesterday Claude asked bookkeeper Nils before it used his connected task tracker. Today, in a fresh conversation, it used the same tool without asking, though the tool's permission still reads **Needs approval**.

The likely cause is the permission mode. If the Claude message box has this setting, Nils chooses **Manual** or **Auto**, and the choice applies to the whole conversation. In **Manual**, Claude asks before it uses a connector tool set to **Needs approval**. In **Auto**, Claude can use that tool without asking, unless an automated check flags the action as risky. New conversations can start in **Auto**, so he should check the mode before he starts.

On Team and Enterprise plans, Claude may still ask before using a tool that can make changes, even in **Auto**, unless an admin allows it.